Goony is a plugin in the Claude Marketplace that plans a user's whole week from their chat with Claude. Its listing names classes, deadlines, gym, shifts and plans with friends as things the plan covers. The marketplace listed Goony under "Trending now," a heading for plugins that were growing fast that week.